# Worked Example: From Statement Lines to Historical Metrics

Task 2 of the initiating-coverage skill in Anthropic's anthropics/financial-services repository has Claude compute a "Historical Metrics" sheet from a public company's extracted statements. The figures below are hypothetical, in $ millions.

**Income statement inputs.** The "Historical Income Statement" sheet runs from revenue (total, plus segments if disclosed) through cost of revenue, gross profit, operating expenses (R&D, Sales & Marketing, G&A), EBITDA, EBIT, interest, other income or expense, pre-tax income, tax and tax rate, and net income. It ends with basic and diluted EPS and share counts. Suppose revenue is 1,000, against 800 a year earlier, gross profit is 600, EBIT is 200 and net income is 150.

**Cash flow inputs.** The "Historical Cash Flow" sheet opens with that net income. It lists depreciation and amortization (D&A), stock-based compensation, changes in receivables, inventory and payables, and cash from operations (CFO). Investing lines cover CapEx and acquisitions, financing lines cover debt issuance or repayment, equity and dividends, and the sheet closes with net change, beginning and ending cash. Suppose D&A is 50, CFO is 240 and CapEx is 90.

**Results.**
- EBITDA is undisclosed, so it is EBIT + D&A, or 250.
- YoY revenue growth is 25%.
- Margins are 60% gross, 25% EBITDA, 20% operating and 15% net.
- Free cash flow, CFO minus CapEx, is 150, an FCF margin of 15%.
- With current assets of 500 and current liabilities of 250, the current ratio is 2.0.

The sheet also carries the Debt/Equity ratio and ROIC, which the skill approximates as NOPAT / Invested Capital.